**`[claude-code:unrecognized_model]`**

`[claude-code:unrecognized_model]` begins a line that Claude Code writes when it sends a request for a model ID its version doesn't recognize and finds no `modelOverrides` entry mapping that ID to a model it does recognize. `modelOverrides` is the setting that holds such mappings. The request still goes out, using the ID exactly as configured. Before v2.1.233, no line was written in this case.

```text
[claude-code:unrecognized_model] {"model":"my-proxy-model","query_source":"sdk"}
```